**Q: Beginner here. My system prompt spans several lines and looks awful as a command-line argument. Is there a tidier way to create the agent with `ant`?**

Write the whole agent as YAML in a heredoc, which is a block of text that the shell feeds to the command's stdin. Anthropic's `ant` CLI reads it as the request body for Managed Agents (beta):

```sh
ant beta:agents create <<'YAML'
name: Research Agent
model: claude-opus-5-6
system: |
  You are a research assistant.
  Cite sources for every claim.
tools:
  - type: agent_toolset_20260401
    default_config: {permission_policy: {type: auto}}
    configs:   # a research agent needs the web; otherwise set both to false
      - {name: web_fetch, enabled: true}
      - {name: web_search, enabled: true}
YAML
```

The `system: |` block holds the multi-line prompt, and the final `YAML` line ends the body. Keep the quotes in `<<'YAML'`, since they disable shell expansion inside it.